**One-word server names after a Compose upgrade**

A community radio station's playlist agent runs on Docker Compose. Its `issuer_url` uses the short name `proxy`, and a separate setting reaches an outside host simply called `archive`, which no credential or existing session refers to. The station is upgrading self-hosted Claude Managed Agents from 0.17.0 to 0.20.0.

These are dotless hostnames, and upgrades from 0.17.0 or earlier treat them in two ways.

A dotless name in an `issuer_url`, a vault credential, or a URL that an existing session uses stops resolving. It must be kept, because tokens and credentials depend on it. In `docker-compose.yml`, the station maps `proxy` to its address under `extra_hosts` for `cma-server`, and does the same for any `cma-egress` service.

Any other dotless name for an outside host is replaced by its fully qualified name, which covers `archive`.